For cost planning, assume the worst case: nothing cached survives when a Claude API application switches its thinking type, resizes its thinking budget, or picks a new top-level effort between requests. Some models keep part of the cache through such changes, but a full invalidation is the safe assumption. The cause is that Claude's prompt contains the effort level and the thinking settings, which ties `thinking.type`, `budget_tokens` and top-level effort to the contents of the prompt cache.